**Q: When did the Anthropic Java client start sending timeout headers? I assumed that came with the fine-grained timeout settings.**

Those were two separate releases, and the headers came first. The Anthropic Java SDK began sending client-side timeout headers in version 0.2.0, released on 2025-02-12. Granular timeout configuration arrived about three weeks later, in version 0.6.0 on 2025-03-05. So versions 0.2.0 through 0.5.0 had the header behavior but predated the granular settings. Version 0.2.0 made one other client change: it removed unnecessary enums. That removal was listed as a feature of the release and was not marked as a breaking change.